Before automating the link between their Google Cloud bucket and Claude, two founders of a houseplant-care app argue over tooling. One favors raw cURL, the other a client library, and the deciding question is how much header work each leaves them.

The task is setting up customer-owned storage through the Admin API. This Enterprise Frontier Safeguards (EFS) feature is in beta and keeps Sealed Safety Data in your own bucket.

With cURL, they write three headers on every request: `authorization: Bearer` plus the `org:admin` token, `anthropic-version: 2026-10-21`, and `anthropic-beta: efs-2026-10-01`.

The `ant` CLI or an Anthropic SDK takes over the credential and `anthropic-version`. It also adds the EFS beta header on External Storage requests, which work with Anthropic's record of the bucket. One manual step remains: workspace requests that set `inference_data_privacy` still need `efs-2026-10-01` passed explicitly.